An auction house's lot-cataloging agent pauses for ten seconds after each turn. A code comment explains why: "wait for the server's cleanup job to finish trimming history." The developer who inherited the agent wonders whether the pause does anything useful.

The trimming is context editing, a beta feature of the Claude Messages API requested through `context_management` on `/v1/messages` with the header `context-management-2025-06-27`. It has two server-side edits: tool use clearing (`clear_tool_uses_20250919`) and thinking clearing (`clear_thinking_20251015`). Both are applied in real time, before the prompt reaches Claude, so the pause is waiting on nothing and can be deleted.

Real-time application is also the detail attached to the feature's data handling. Context editing is eligible for zero data retention, with restrictions for Covered Models, and the explanation given with that status is that both kinds of edit are applied in real time.